**How do I hand a CSV to a Claude Managed Agents session?**

*I'm new to Managed Agents and have a data file on my server. Do I paste it into the prompt?*

There's no need to. Upload the file through the Files API first, then list the returned ID as `file_id` in the `resources` array when you create the session. In the TypeScript SDK (beta namespace):

```ts
const file = await client.beta.files.upload({
  file: fs.createReadStream("data.csv"),
});

const session = await client.beta.sessions.create({
  agent: agent.id,
  environment_id: envId,
  resources: [
    { type: "file", file_id: file.id, mount_path: "/data.csv" }
  ],
});
```

The upload must come first, since the resource entry needs its ID. Resources are resolved when the session is created, so a bad `file_id` shows up on the `sessions.create` call, not partway through a run.